# How to write `build.gradle.kts` for the Anthropic Java SDK, block by block

Calling the Claude API from Java starts with two tools on your `PATH`: a JDK at version 25 or later, and a build tool, which can be Gradle or Maven. These steps follow the Gradle route.

**1. Create the source directory.** The program file, `QuickStart.java`, belongs in `src/main/java`.

```bash
mkdir -p claude-quickstart/src/main/java && cd claude-quickstart
```

**2. Look up the SDK version.** Maven Central lists the current release under the artifact `com.anthropic/anthropic-java`. The Claude API quickstart pins 3.27.0, in its Gradle file and its Maven file alike, so compare that number with the listing before you copy it.

**3. Save the build file.** It consists of five blocks:

```kotlin
plugins {
    application
}

repositories {
    mavenCentral()
}

java {
    toolchain {
        languageVersion = JavaLanguageVersion.of(25)
    }
}

dependencies {
    implementation("com.anthropic:anthropic-java:3.27.0")
}

application {
    mainClass = "QuickStart"
}
```

**4. Check each block.**

- `plugins` applies one plugin, `application`.
- `repositories` names `mavenCentral()` as the place to get dependencies.
- `java` sets the toolchain's language version to 25, the same number as the minimum JDK.
- `dependencies` has a single entry, the Anthropic Java SDK, written as group, artifact and version separated by colons.
- `application` points `mainClass` at `QuickStart`, matching the file `QuickStart.java`.

**5. Run the project.** Once `QuickStart.java` is saved and you have either signed in with `ant auth login` or set `ANTHROPIC_API_KEY`, start it with `gradle run`.